Three ingredients go into the prompt that Anthropic's legal summarization example sends to Claude: the list of details to pull out, instructions on how to summarize, and the agreement's text. The caller supplies only the text string and the list, and a helper function builds the rest. In Python that helper is defined as follows, with Claude Opus 5.6 as the default model:

```python
def summarize_document(
    text, details_to_extract, model="claude-opus-5-6", max_tokens=16000
):
```

Its name follows each language's style: `$summarizeDocument()` for PHP, `SummarizeDocument()` for C#, and `summarizeDocument()` for Java, Go and TypeScript.